Enterprise applications → New application in the Entra Admin Center is where Claude gets added when setting up Microsoft Entra ID single sign-on (SSO). Search the gallery for "Claude" and select it if it is available. Otherwise, choose **Create your own application**, name the application "Claude", select **Integrate any other application you don't find in the gallery**, and click "Create". The step is the same for Team plans, Enterprise plans, and Console organizations.